**Q: Strange one. My script flags plugins whose content scan reports `credential-exposure`. It hasn't flagged anything lately, and it throws no errors. Where should I look?**

Look at the string you compare against. The release notes for version 2.20.0 of Anthropic's `ant` CLI (2026-12-14) reported that the plugin field `content_scan.reason` became an enum, meaning a fixed set of values, and that its values changed from kebab-case (hyphens) to snake_case (underscores):

```text
old: credential-exposure
new: credential_exposure
```

Code that compares the old strings stops matching, with no error, which fits your symptom. Update every comparison on `content_scan.reason` to the snake_case form, because the change applied to the field's values in general and `credential_exposure` is just one example.